**A lab database with no terminal commands**

Three bioinformaticians in a university lab work in Claude Code all day. They keep copying sample records from the lab's tracking system into their sessions by hand. The system has an API, but nobody ever wrote terminal commands for it.

Since the people who need the system use Claude Code and the system has no command line tool (CLI), the lab should build an MCP server. MCP, the Model Context Protocol, is an open-source standard, and an MCP server gives Claude tools that act through the system's API.

Either kind of server fits. A local MCP server runs on one person's computer, where Claude Code can use it. A remote MCP server is hosted on the internet, which takes a little more work up front, and it needs a sign-in before real users connect.